An element pleaded on information and belief, with no factual support behind it, counts as a 12(b)(6) target when a civil element chart is framed for the pre-filing or pleadings stage. The test applied at that stage is plausibility for every element alleged in the complaint, under *Bell Atl. Corp. v. Twombly*, 550 U.S. 544 (2007) and *Ashcroft v. Iqbal*, 556 U.S. 662 (2009). This framing comes from Step 5 of the civil workflow in the `/claim-chart` skill of Anthropic's claude-for-legal repository.